A deal has gone cold, for the business-pulse skill in Anthropic's Small Business plugin, when it is still in an open stage and its last activity was over 7 days ago. Finding HubSpot's "Last Activity Date" for deals takes the correct property name. The skill notes that neither `hs_lastactivitydate` nor `hs_last_activity_date` exists; the property to filter on in `search_crm_objects` is `notes_last_updated`.